To keep a Claude agent from writing complete account, card or government ID numbers into files, messages or notes, the system prompt can allow full numbers only when the task needs them. Claude is also told to check who will read the output before including such a number, and to give just the last four digits when pointing to the record is sufficient. Those instructions make up the first three sentences of Anthropic's "Payments, account numbers, and financial records" block, and they are the reason the block is useful for agents that never handle payments.